When deploying the merchant agent from anthropics/commerce-agents, which staff use to run a business's back office, the settings are gathered in a single object. Guardrail limits and approval are set there, as are the analysis settings and budgets. The same object carries the system switches whose names follow the pattern `enable_*`, the `stage_shows_preview` setting and the grounding lexicons. A deployment constructs this object itself; it is `MerchantAgentConfig`, found in the `config.py` module of the `merchant_agent` package.